**Which boxes in Claude's Azure key dialog do I fill in, and which do I skip?**

Fill in three and skip one. To add an Azure Key Vault key as a customer-managed encryption key (CMEK), enter these values from Azure:

- **Vault URI**, the vault's `properties.vaultUri` value from `az keyvault show`
- **Key name**, the name of your key in the vault
- **Tenant ID**, the vault's `properties.tenantId` value from the same command

Leave **Client ID** empty. The rule is the same in the Claude Console for Claude Platform and in claude.ai for Claude Enterprise. Before clicking **Add**, check that your key has the **Organization tag** shown in the dialog box. On Claude Enterprise, adding the key can't be undone.